A litigator who already set up the litigation-legal plugin may later need to alter a single item, such as a risk calibration, a house style rule, an escalation contact or a landscape note. Repeating the full cold-start setup interview or hand-editing YAML is unnecessary for that. Requests like "update my profile", "edit my config", "change my [thing]" or "customize" are handled by a guided skill that accepts either a profile section's name or a free description of the change as its argument. In Anthropic's claude-for-legal repository on GitHub, that skill is invoked as `/litigation-legal:customize`.